**Q: Did Descript's agent eval system stay a tool for checking model swaps, or did it grow into something else?**

It grew. According to the description of "Evals for subjective, stateful agents," Descript's session at Anthropic's Code w/ Claude 2026 developer conference, the team's rubric-driven, replayable evaluation (eval) system evolved into a development flywheel, meaning a cycle that keeps feeding further development. The description names what powers that flywheel: real user dissatisfaction signals. In its own words, the system "Evolved into dev flywheel powered by real user dissatisfaction signals." The underlying system was built from real user projects and, per the same description, gives quality, cost, latency, error and token signals in less than 6 hours for each model change.